**An agent that gave up is not an agent that finished**

All dynamic workflow runs in a Claude Managed Agents (beta) session have ended, and then the session goes idle because the agent abandoned an error. Has the agent already seen the last run's ending notice? The event can't answer, since giving up can happen on either side of reading it. Marking the job done at this point would be a guess. The idle described here is the one whose stop reason is `retries_exhausted`.